**Sign-off template: enabling Enterprise Frontier Safeguards on a workspace that is already live**

Use this template to approve turning on Enterprise Frontier Safeguards (EFS), which is in beta on Claude Platform, for a workspace that serves traffic today. The approver initials each statement that applies.

**A. Data eligibility**

- This workspace doesn't handle protected health information (PHI). A workspace that does must not move to EFS, and the request is rejected.
- If the organization already has EFS access and holds both a Legacy Zero Data Retention (ZDR) arrangement and a Business Associate Agreement (BAA) with Anthropic, the admin expects a required PHI checkbox in the Claude Console. It appears each time EFS is turned on for a workspace, not just the first time.

**B. Choices with no rollback**

- The bucket's owner accepts that the bucket becomes tied to this organization once a workspace uses it. The tie is treated as permanent.
- If a customer-managed key is being attached, the approver accepts that attaching it is permanent, that it turns off some features, and that the limitations of customer-managed keys have been read.

**C. Transition period**

- The plan allows up to a day after saving for a customer-managed key to take effect, because the workspace already carries traffic.
- The plan states which retention rule covers the time before the bucket selection takes effect. Normally, Sealed Safety Data (encrypted prompts, responses, and model reasoning) might go to Anthropic-managed storage during that time, so only test requests with no sensitive data are sent. For an existing workspace on **Legacy ZDR** that is receiving its first bucket, Anthropic instead retains no more of the workspace's data than it does on Legacy ZDR.